# How to get API and data-model help from the system-design skill

The `system-design` skill belongs to the Engineering plugin in Anthropic's `anthropics/knowledge-work-plugins` repository on GitHub, in the file `engineering/skills/system-design/SKILL.md`. Its job is to help with designing systems, services and architectures, and with evaluating architectural decisions.

**Install the plugin.** Two commands add the marketplace and then the plugin:

```bash
claude plugin marketplace add anthropics/knowledge-work-plugins
claude plugin install engineering@knowledge-work-plugins
```

**Phrase the request.** The skill's description lists four trigger phrases: "design a system for", "how should we architect", "system design for" and "what's the right architecture for". It also applies when a user needs help with API design, data modeling or service boundaries, so a request on one of those topics fits the skill even without a listed phrase.

**Look to the Deep Dive step for detail.** Deep Dive is the third step of the skill's framework, and it holds the detailed API and data work. It takes up data model design and API endpoint design, for which it names REST, GraphQL and gRPC. The same step covers caching strategy, queue/event design, and error handling and retry logic.

**Know what the result should contain.** The skill instructs Claude to produce clear, structured design documents. Those documents are to include diagrams, which may be ASCII or described in words, along with explicit assumptions and trade-off analysis. Claude is also told to always identify what it would revisit as the system grows.